**When a new teammate starts in Manual mode**

A freshly spawned teammate in a Claude Code agent team can show Manual mode even though the lead session is in a different one. That happens when the lead is in `dontAsk` mode, the exception to the rule that teammates begin with the lead's permission mode. Version matters for split-pane display: Claude Code v2.1.317 or later is needed for a split-pane teammate to start in Manual when its lead is in Manual or `dontAsk`. Setting `CLAUDE_CODE_EXPERIMENTAL_AGENT_TEAMS=1` is required to use this experimental feature at all.